Contract-level diligence findings in the corporate-legal plugin of anthropics/claude-for-legal start in `diligence-issue-extraction`, and consent items drawn from the scheduled contracts end up on the checklist in `closing-checklist`. One skill sits between those two points, taking the findings as its input, building the disclosure schedule of Material Contracts and handing the consent items onward. That skill is `material-contract-schedule`.